`sshHostAllowlist`, `claudeCodeProcessWrapperEnabled` and `inferenceBedrockAwsDir` are the three Claude Desktop keys that can keep new SSH sessions on Amazon Bedrock from using a host's AWS profile. Administrators should deliver them where users can't change them. The keys govern new sessions and can't be counted on to end a Claude Code engine that is already running on a host. To end one, stop its processes on the host and revoke its credentials in AWS.